**Q: We're moving a Zoom Video SDK prototype from the NPM package to the script-tag build. My assumption is that the join flow stays the same. Correct?**

Yes. In the session join example of the partner-built Zoom plugin (anthropics/knowledge-work-plugins repository), the CDN version, which loads the SDK through a script tag, runs the same sequence as the NPM version:

```javascript
async function init() {
  await client.init('en-US', 'Global', { patchJsMedia: true });
  await client.join('topic', 'JWT', 'User');
  stream = client.getMediaStream();
}
```

The strings `'topic'`, `'JWT'` and `'User'` are placeholders for your session name, token and display name. After the stream is obtained, event setup and media start are the same as in the NPM version. One thing does change: `ZoomVideo` comes from `WebVideoSDK.default` instead of an import.